**I told everyone on our Claude Enterprise plan to keep effort on Max for the best answers. Only the model affects cost, right?**

No. Model choice does have a direct and significant impact on spend, but effort level is a second consumption lever. Effort level is how much thinking Claude applies to each response, which users can choose, and higher levels consume more tokens than lower ones. Leaving everyone on Max therefore raises your organization's consumption. Revise the guidance so that people reserve Max effort for only the most demanding tasks and use a lower effort level for routine work.